Tomás is a senior developer who opens his laptop each morning to a longer list of proposed changes awaiting his approval. His colleagues now let AI tools do much of the writing, and he cannot keep up with the reading. He wonders whether anyone else has named this bottleneck.

Anthropic's webinar "How the Claude Code team does code review," scheduled for November 18, 2026, starts from this difficulty. Its announcement states: "When agents write the code, pull requests pile up faster than anyone can read them." A pull request is a proposed code change submitted for review before it is merged. In this framing, the limit is reading speed: agents produce changes more quickly than people can examine them. Anthropic describes its own response as moving most of the reading to machines while focusing human attention where the risk is.